**What `Fn::Select` signals during storage setup**

`Fn::Select`, named in an error that ends a CloudFormation deploy at once, signals that the stack's name and the `RoleDigest` value don't match. This applies to the setup of customer-owned storage for Enterprise Frontier Safeguards (EFS, in beta). Nothing changed in the failed attempt, so run the command from the Claude Console's **Connect storage** dialog exactly as shown. One case differs: if you were updating a stack with another name, keep that stack as it is and contact your Anthropic account team.